Two weeks before planting season, the developer of a garden-planning app sees that the Claude model behind its crop-rotation advice has a newer version. Her first instinct is to edit the model ID in the Claude API request and ship it. Changing only the model ID can cause errors, so the upgrade should be tested first, in five steps:

1. Check whether the new model has data retention requirements. Some models, such as Claude Fable 5.2, do.
2. Work through the new model's migration guide.
3. Audit the app's prompts against the new model.
4. Sweep effort, the parameter that governs how much thinking, tool calling, and self-verification the model does. The default level can differ between models, and so can the amount of thinking at each level.
5. Compare the new model's score and cost per completed task with the current model's.